**Priority areas of the MCP roadmap: how to read them**

A priority area on the Model Context Protocol (MCP) roadmap has named owners, listed deliverables and open scope. The owners are the Core Maintainers responsible for the area, and anyone interested in contributing can reach them on Discord. The items listed under the area are the deliverables prioritized for the roadmap period. Everything else in the area is open scope, within which Working Groups are expected to define and contribute further work.